The quick-start pattern for `@zoom/videosdk-react`, the React SDK for the Zoom Video SDK, calls two hooks: `useSession` with a topic, token and user name, and `useSessionUsers()` for the participant list. It returns early with a message when `isLoading` or `isError` is true. Once `isInSession` is true, every participant is mapped to a `VideoPlayerComponent` inside one `VideoPlayerContainerComponent`.

```tsx
function VideoChat() {
  const { isInSession, isLoading, isError } = useSession(
    "session123",
    "your_jwt_token",
    "User Name"
  );
  const participants = useSessionUsers();

  if (isLoading) return <div>Joining session...</div>;
  if (isError) return <div>Error joining session</div>;

  return (
    <div>
      {isInSession && (
        <VideoPlayerContainerComponent>
          {participants.map(participant => (
            <VideoPlayerComponent
              key={participant.userId}
              user={participant}
            />
          ))}
        </VideoPlayerContainerComponent>
      )}
    </div>
  );
}
```